A designer who is new to the terminal uses Claude Code for small website edits. Changing a preference with the keyboard alone feels slow to him, and he keeps reaching for the mouse in the long settings list.

In fullscreen mode, the mouse works there. Claude Code 2.1.271 (September 14, 2026) added mouse support to the `/config` panel in fullscreen mode. He opens the panel with:

```
/config
```

Three mouse actions came with the release. The wheel scrolls the settings list, a click on a setting's value changes it, and the row under the pointer is highlighted so he can see which setting he is about to touch. The support was added for fullscreen mode, so he needs to be in that mode for the panel to respond this way.